**Worked example: assigning graders to the fields of report r032**

Claude Academy's Introduction to Evals course follows Meridian, a fictional engineering consultancy whose extraction prompt pulls three fields from each monthly project report. To test Claude models on that prompt, each field needs a grader, meaning anything that grades an answer: code, a model, or a person. One option is an LLM judge, a second model that reads an answer and rules on whether it is right.

The principle is to use code for every field it can check exactly and hand the judge only what remains. Code is the quickest and most reliable method and scales to any number of cases, whether it tests for an exact match or for a key phrase.

Report r032 has these expected answers:

- `project_id` is `MER-2524`. An ID is either right or wrong, so code grades it by exact match.
- `schedule_status` is `delayed`. The field can only be `on_track`, `at_risk`, or `delayed`, so exact match works here too.
- `top_risk` is "Utility relocation by the gas company is running four weeks behind their committed schedule." The same risk can be worded many ways, so this field goes to the judge.

There is one exception for `top_risk`. When a report names no risk, the expected answer is `null`, JSON's empty value, and code can check that exactly. A small Python function captures the routing, with `None` standing for `null`:

```python
def grader_for(field, expected):
    if field in ("project_id", "schedule_status"):
        return "code"
    if expected is None:   # top_risk on a report with no risk
        return "code"
    return "judge"
```